The policy-monitor sweep, a function of the privacy-legal plugin in Anthropic's claude-for-legal GitHub repository, examines DPA (data processing agreement) reviews that are signed or approved. It extracts the subprocessors added, the data locations agreed to, the processing purposes covered, and any obligations to data subjects that the DPA terms create. Its flags cover subprocessors missing from the policy (if the policy names subprocessors), new processing categories, new data locations, and obligations inconsistent with the policy.